The rate limit for the Claude Enterprise Analytics API defaults to 60 requests per minute. It is enforced for the organization as a whole, not for each API key, and it covers all endpoints in the API together. Calls for user activity and calls for cost reports therefore draw on one allowance. If the default is too low for your use case, your Anthropic account team is the contact for discussing an adjustment.